**Resuming a sub-agent without its system messages**

A sub-agent's transcript is saved, then replayed to the Claude API later with its mid-conversation `role: "system"` messages missing. The `thinking` blocks in that transcript were produced with those messages present, so preserved thinking sees a changed history. Regenerating one of the messages in place is a break as well. Saving them as part of the transcript and sending them back word for word avoids both problems. Several dropped messages are diagnosed as `system_blocks_stripped`, and an in-place re-render as `system_block_rerendered`.